When money runs out on a hiking-trail guidebook compiler, the code closes every connection at the first sign of it and shows "stopped". Later the team notices that one region's helper was still in the middle of a request at that moment.

A Claude Managed Agents (beta) multiagent session has a single budget shared by all its threads, the separate event streams in which its agents run. Reaching that cap does not necessarily halt them together. Threads pause independently, and one can pause while another finishes its in-flight request. Each pause is reported as `session.thread_status_idle` with `stop_reason: budget_reached`, naming the thread by `session_thread_id` and `agent_name`.

The compiler should mark only that thread as paused and keep reading the session stream for the rest. Session status aggregates the threads: while any thread is `running`, `session.status` is `running` as well.